**Permission screen**

A permission screen is the page in a developer's system where a person allows an OAuth client to access their account with that developer. Claude is one such OAuth client. Having this page is a prerequisite for sign-up with Claude from a connector, the beta feature that lets new users sign up for an application while adding its connector in Claude.